**Agent identity and delegation (MCP roadmap deliverable)**

Agent identity and delegation is planned work of the Agent Identity Working Group under the Model Context Protocol (MCP) roadmap updated 2026-11-16. Its aim is an opinionated way for agents to reach MCP servers through their own identity or through a user-delegated identity. Three mechanisms are the focus: Workload Identity Federation, the Identity Assertion JWT Authorization Grant (ID-JAG) used by Enterprise-Managed Authorization, and RFC 8693 token exchange. The effort is to be coordinated with the IETF OAuth and WIMSE working groups. As with other roadmap items, it may shift or be deferred.